The Tools field in the Claude Console agent builder extends what a Claude Managed Agents agent is able to do. It draws on two kinds of tools: those in a pre-built agent toolset, and MCP tools. Tools are one of the fields of an agent definition that the builder steps through, alongside the model and system prompt, MCP servers and skills. The builder is in beta on every model.